**Supporting old and new Claude models in the same codebase**

A library that lets callers pick any Claude API model needs two ways to turn on extended thinking. For an older model it has to supply a token count: no fewer than 1024, and strictly below the request's `max_tokens`. With `max_tokens` at 16000, a value of 8000 fits, written as `thinking: {type: "enabled", budget_tokens: 8000}`. For Sonnet 4.6+, Opus 4.6+ and Fable / Mythos 5/5.1/5.2, the library sends no count and uses adaptive thinking:

```typescript
thinking: { type: "adaptive" }
```